A technical writer set up Claude Code to run a spell-check after each file write, and can't tell whether it ever runs. He has been adding lines to the script that append notes to a scratch file. He also tried `claude --debug` and saw nothing extra on screen.

Claude Code already records this. His spell-check is a hook, and hook execution details are written to the debug log file. The `--debug` flag doesn't print to the terminal; its log is at `~/.claude/debug/<session-id>.txt`. To write the log to a known location instead, he starts Claude Code with `claude --debug-file <path>`.

A `PostToolUse` hook on the `Write` tool whose command prints `hook-ran` produces entries like these:

```text
2026-07-19T02:03:24.382Z [DEBUG] Hook output does not start with {, treating as plain text
2026-07-19T02:03:24.382Z [DEBUG] "Hook PostToolUse:Write (PostToolUse) success:\nhook-ran"
```